**Q: My code treats `structuredPatch.length === 0` as "Claude created a new file". That's safe, right? This is the TypeScript Agent SDK.**

It isn't. In the output of the `Write` tool, `structuredPatch` is the array of diff hunks, and a newly created file is only one of four cases in which it comes back empty. It is also empty when the write changed nothing, when the diff timed out, and when the overwritten content was larger than about 10 MB, where Claude Code skips the diff.

The same `FileWriteOutput` result has a `type` field whose value is `"create"` or `"update"`, so read that instead of inferring from the patch length:

```typescript
function isNewFile(out: { type: "create" | "update" }) {
  return out.type === "create";
}
```